**Troubleshooting: a batch isn't in the workspace where you expected it**

A batch was submitted to Claude Models on Google Cloud (Anthropic managed), the Anthropic-run Claude API that is reached through a Google Cloud project, yet it's missing from the intended workspace. Work through these checks in order.

**1. Confirm which workspace the request named.** Every workspace has its own ID. Batches belong to the workspace whose ID was set for the request, and so do files, skills, Claude Managed Agents sessions and other workspace resources. The beta SDK client and the `ant` CLI both read the project and workspace from the environment, so inspect these two variables in the shell or job that made the call:

```bash
export ANTHROPIC_GOOGLE_CLOUD_PROJECT="my-project-id"
export ANTHROPIC_GOOGLE_CLOUD_WORKSPACE_ID="wrkspc_01AbCdEf23GhIj"
```

**2. Compare the value with the real ID.** Open the Claude Console and go to **Settings > Workspaces**. A valid ID starts with `wrkspc_`. If you can't open the Claude Console, ask a person who can to send you the ID.

**3. Check that the workspace was ever created.** Setup produces an Anthropic organization with only the Default Workspace. Any other workspace has to be created at **Settings > Workspaces**. Workspaces can be renamed or archived on that page too, apart from the Default Workspace, so a familiar name may have changed.

**4. If the call came from `ant`, look at its version.** A release without support for Claude Models on Google Cloud (Anthropic managed) ignores the `ANTHROPIC_GOOGLE_CLOUD_*` variables. It either fails with an authentication error or sends the request to the Claude API with any other credential you've set up. In the second case the request never targeted your Google Cloud workspace. Update `ant` to the latest version and submit again.